The evaluation suite that an organization keeps for its Agent Skills (test queries submitted with each packaged set of instructions for Claude) also sizes the active Skill set. Use it to measure recall accuracy, meaning how reliably the right Skill is selected, as each further Skill is added. When the measurements show performance degrading, stop adding Skills. On the Claude API, the maximum of 20 Skills per request still applies whatever the measurements say.